**Command smuggling and sandbox writes in Claude Code**

Preventing command smuggling was the purpose of a change to how Claude Code parses heredoc delimiters. A companion change stopped writes to one directory, `.claude/skills`, while Claude Code is in sandbox mode. The improved parsing and the write block shipped together, and the version that contains them is Claude Code 2.1.38.